Caching, streaming and limits are treated like any other candidate change in `/claude-api latency-optimize`, the claude-api skill's workflow for speeding up Claude API applications. None of the three is accepted on reputation. Each counts as a win only after the project's eval (its test of answer quality) shows quality held and a timing measurement shows a shorter wait, both on the application's own workload. The reason given for testing them is that every workload differs.